**What's inside the AdWhispr Ads & Marketing Agent plugin?**

The "What's included" list on the Claude marketplace page for AdWhispr Ads & Marketing Agent shows six items:

- `ads-manager`, for managing and optimizing your own ad accounts from chat
- `agency-multi-account`, for running several clients' ad accounts from one chat
- `brand-vs-brand`, for comparing two brands' ad strategies
- `budget-reallocation`, for moving budget from losers to winners
- `campaign-review`, for reviewing, managing and optimizing your own campaigns
- `chatgpt-ads`, for launching and managing ChatGPT ads (OpenAI Ads)

Those short descriptions follow the listing's own account of each item.